The maintainer of an internal handbook has noticed that one of her agent's saved notes keeps growing. She wants to know the ceiling and how close the note is to it, preferably without downloading the text.

In the Anthropic Terraform provider's `anthropic_beta_bedrock_memories` data source, a memory's `content` is UTF-8 text with a maximum size of 100 kB (102,400 bytes). The field `content_size_bytes` gives the size of that content in UTF-8 bytes. It is set regardless of the `view` argument, so it is available even under the default `basic` view, where `content` itself is `null`.

```hcl
data "anthropic_beta_bedrock_memories" "all" {
  memory_store_id = "memstore_..."
}

output "sizes" {
  value = [for m in data.anthropic_beta_bedrock_memories.all.items : m.content_size_bytes]
}
```

She compares each number with 102,400.